**`onUserShareStatusChanged` in the Zoom Video SDK for Windows**

`onUserShareStatusChanged` is the callback used to handle screen share status changes in the Zoom Video SDK for Windows. It takes a share helper, a user and a share action. The Zoom plugin's `video-sdk/windows` skill has the handler return early if `pShareAction` is null. Otherwise it reads the status with `getShareStatus()` and obtains the canvas with `getShareCanvas()`, both called on the share action.

```cpp
void onUserShareStatusChanged(IZoomVideoSDKShareHelper* pShareHelper,
                               IZoomVideoSDKUser* pUser,
                               IZoomVideoSDKShareAction* pShareAction) {
    if (!pShareAction) return;

    ZoomVideoSDKShareStatus status = pShareAction->getShareStatus();
    IZoomVideoSDKCanvas* shareCanvas = pShareAction->getShareCanvas();
}
```